**The `items` object of `UntitledMultiSelectEnumSchema`**

Inside `UntitledMultiSelectEnumSchema`, the multiple-choice enum definition without titles, `items` lists the values a user can select. In the meta-schema proposed by SEP-1330, a Model Context Protocol (MCP) proposal created 2025-08-11, `items` requires `type` fixed to `"string"` and `enum`, an array of at least one string. It permits nothing else.

```json
"items": {
  "type": "object",
  "properties": {
    "type": { "const": "string" },
    "enum": {
      "type": "array",
      "items": { "type": "string" },
      "minItems": 1
    }
  },
  "required": ["type", "enum"],
  "additionalProperties": false
}
```

This is the design as accepted, and the current MCP specification has the final say.